**Q: I've been poking around the Claude Tag Slack workspace data source in Terraform and can't find an ID under `sources.enabled.slack_default`. Am I right that there simply isn't one?**

You're right. In the Anthropic Terraform provider's `anthropic_beta_claude_tag_slack_workspace` data source, `sources.enabled` and `sources.environment_id` name the settings level that each of those values comes from. Two of the six levels, `default` and `slack_default`, have empty nested schemas under both, so they hold no identifier attributes.

The levels that point at a specific channel or workspace do carry identifiers. Under `sources.enabled`, for example, `slack_channel` holds a `slack_channel_id` starting with `slch_`, and `slack_workspace` holds a `slack_workspace_id` starting with `slws_`.